# Operator briefing: `anthropic_beta_claude_tag_bundle_target`

This briefing covers day-to-day operation of the resource in the Anthropic Terraform provider that attaches a Bundle to a Slack channel or workspace, an attachment known as a Bundle Target. The provider is public beta software, and Anthropic warns that breaking changes may require configuration updates.

**What goes in the beta header.** Values in the `anthropic-beta` header come from three places:

- `experimental-claude-tag-2026-10-21`, which this resource always sends;
- the `betas` set on the provider;
- the resource's own optional `betas` argument, a List of String that adds values on top of the other two.

Because the first value is always sent, a configuration does not need to list it.

**Maintaining the list.** An edit confined to the resource's `betas` is applied in place, with no destroy and re-create. Should the API stop accepting one of the values, the remedy has two steps: correct the list, then run `terraform apply -refresh=false`.

**What the resource reports.** Two string attributes are read-only. `id` is the Bundle Target's opaque identifier and carries the prefix `btgt_`. `created_at` records when the Bundle was attached.

**Adopting an existing attachment.** The resource supports import. The `terraform import` command takes the resource address followed by an ID made of the bundle ID, a slash and the target ID:

```shell
terraform import anthropic_beta_claude_tag_bundle_target.example_beta_claude_tag_bundle_target '<bundle_id>/<target_id>'
```